**Giving one Claude Code agent its own prompt cache lifetime**

An agent may call for a five-minute or a one-hour prompt cache lifetime of its own. From version 2.1.248 (August 27, 2026), Claude Code let the agent's frontmatter carry that choice as `"5m"` or `"1h"`. The value applied only where no subagent TTL (time to live) setting had been configured. The frontmatter key that held it was `experimental.cacheTtl`.